**How does `/market-trends` divide up the information gathering in the research-agent demo?**

By type of material. Under its Research Approach heading, the `/market-trends` slash command in Anthropic's anthropics/claude-agent-sdk-demos repository instructs the agent to spawn researchers for four categories:

```markdown
Spawn researchers for:
- Industry reports and analysis
- News and recent developments
- Expert commentary and predictions
- Data and statistics
```

In the research-agent demo, a Researcher is a subagent that gathers information from the web using the `WebSearch` and `Write` tools. The demo's Lead Agent spawns Researchers in parallel, and each one saves its findings to `files/research_notes/`.